Marta runs a small landscaping company and already keeps her books, customer list and contracts in familiar business software. She wanted to know whether an AI assistant could work inside those programs without her rebuilding how the office runs.

Claude for Small Business addresses this. Anthropic's Claude changelog announced that it was available and described it as a package of two things: connectors, which link Claude to other tools, and ready-to-run workflows for common jobs. The package is aimed at the tools that small businesses already depend on, such as Intuit QuickBooks, HubSpot and Docusign, so an owner like Marta keeps the software she has.

She would start in Claude Cowork, where the package is toggled on. After connecting her tools, she picks a job, for example chasing invoices.